**Q: I had Claude make a tea timer widget for my Android home screen. It hit zero and my phone stayed silent. Did I miss a notification setting?**

No, that silence is how the feature works. A timer or reminder on a custom Claude for Android widget doesn't ring, and it doesn't send a notification. You have to look at the widget to see it. The same limit applies to a reminder widget, so don't rely on one to alert you at a set time or to wake you up.

Custom home screen widgets, the ones you ask Claude to make in a chat, are in beta on the Pro, Max, and Ultra plans.